**`fallbacks` and the SDK middleware can't share a request**

With the Claude SDKs' beta client-side refusal fallback middleware in use, setting the `fallbacks` parameter on a request raises an SDK error, and this happens before anything is sent to the API. The middleware, which retries refused requests on other models, reads its models from its own fallback list. Entries in that list have the same shape as a `fallbacks` entry, so they belong there and the request leaves `fallbacks` out.